**Q: I'm on a Mac and I'd like Claude Code's answers shown without asterisks and backticks. Is there a simple setup?**

On macOS or Linux, register a MessageDisplay command hook, which can replace assistant text as it is displayed. Add this to your settings file:

```json
{
  "hooks": {
    "MessageDisplay": [
      {
        "hooks": [
          {
            "type": "command",
            "command": "${CLAUDE_PROJECT_DIR}/.claude/hooks/plain-display.sh",
            "args": []
          }
        ]
      }
    ]
  }
}
```

Save the script as `.claude/hooks/plain-display.sh` in your project and make it executable with `chmod +x`:

```bash
#!/bin/bash
jq '{hookSpecificOutput: {hookEventName: "MessageDisplay", displayContent: (.delta | gsub("\\*\\*"; "") | gsub("`"; ""))}}'
```

The `jq` command reads each batch from stdin, removes bold markers and inline code backticks from `delta`, and returns the result as `displayContent`. Batches with no markdown pass through unchanged, and the transcript keeps the original text.